A city library's systems administrator has been asked to let staff connect Claude to the library's RT (Request Tracker) instance. Her first question is which parts of the connection can write to tickets, because she wants to brief the staff on those before they start.

The RT (Request Tracker) MCP server, a plugin in the Claude marketplace, has four tools for creating and changing tickets:

```
create_ticket
update_ticket
add_comment
add_reply
```

The first two match the plugin's support for creating and updating tickets, which includes custom fields, custom roles, links, and date fields. The other two match its support for adding comments and replies, with a separate tool for each. Since the server connects Claude to a live RT instance via the REST2 API, these four tools act on the library's real tickets.